**Worked example: a morning of collections with Zoho Books and Claude**

A bookkeeper who has connected Zoho Books to Claude through the marketplace plugin wants to deal with money that customers owe. The session below follows the features in the plugin's listing.

*First request: "What needs my attention today?"* The listing says Claude can give a quick rundown covering overdue invoices, open quotes, and pending orders. The items come ranked by what matters most, so the bookkeeper has an order in which to work.

*Second request: "Show me the unpaid and overdue invoices and the outstanding balances."* This is the receivables feature, where receivables means amounts that customers still owe. It shows unpaid invoices, overdue invoices, and outstanding balances.

*Third request: "Draft a payment reminder for each of these customers."* The plugin can have one reminder drafted per customer. The listing's word is "drafted", so what the bookkeeper receives is reminder text for each customer.

*Fourth request: "Record these three customer payments."* Suppose three customers have paid since yesterday. The bookkeeper can give all three payments in a single message, because the plugin accepts several customer payments in one request. According to the listing, Claude records each payment against the right invoice. Expenses can be batched in the same way, so several of them could go into one further message.